Ben administers the repositories of a logistics firm. One check has to happen without exception when his team uses Claude Code, and his current approach is to write it in capital letters in an instructions file and hope that emphasis is enough.

A hook is the correct place for that rule. Claude Code offers three places for instructions: the `CLAUDE.md` file for always-on conventions, skills (folders with a `SKILL.md` file) for task-specific procedures, and hooks. The first two share a limit, since both are instructions that Claude follows. A hook differs because it is code that actually runs. When skipping a rule is unacceptable, it should not be left to instruction-following. Ben moves the mandatory check into a hook and leaves naming conventions in `CLAUDE.md` and repeatable procedures in skills.